**How do I choose whether the Claude API shows me what the model was thinking?**

Set the `display` field inside the `thinking` parameter of your Messages API request. It decides what each `thinking` content block in the response returns:

- With `"summarized"`, the block's `thinking` field contains a summary of the thinking.
- With `"omitted"`, that field comes back empty.

You can set `display` with `type: "adaptive"`, where Claude determines how much to think, or with `type: "enabled"`, the legacy manual extended thinking mode that Claude 4.7 and later models reject.

To see summaries from Claude Opus 5.6, for instance, include this in the request body:

```json
{"thinking": {"type": "adaptive", "display": "summarized"}}
```

What you get back is a summary of the thinking, not the full thinking.